**A slow first turn after stepping away**

Coming back to Claude Code after a long break, you may notice that the first response takes longer than usual. The cached start of the request expired while no requests were hitting it, so the whole input is computed again and cached anew. Steady work avoids this, since every cache hit restarts the inactivity timer. The limit at work here is the prompt cache's lifetime.